**Decision guide: where should a repeated Claude Code job run?**

Claude Code can be automated in four ways, which line up along a spectrum from building nothing to building the most. Begin at the first option and move to a later one only when the job needs extra control.

**Is it the same prompt on a recurring trigger?** Use a cloud scheduled task, the feature formerly called a routine. It runs on Anthropic's managed infrastructure, so you have nothing to build or host, and it is the default for repeat work. A morning dependency audit belongs here, as does a triager that fires when a new pull request comes in, or a daily scan of Sentry tickets to find the most urgent ones. Cloud scheduled tasks are a research preview, and a recurring schedule runs at most hourly.

**Does the job need your environment, or logic wrapped around the run?** Use headless mode, now also called non-interactive mode. The `-p` flag, short for `--print`, runs Claude Code as a one-shot command with no interactive UI. It reads standard in and writes standard out, so data can pass through it in a script just as it passes through any other shell tool:

```bash
claude -p "summarize the changes in this diff"
```

**Does CI need the same setup on every machine?** Add `--bare` to the headless command. Bare mode does not use your subscription login, so `ANTHROPIC_API_KEY` has to be set first.

**Does the work belong inside your own product?** Use the Agent SDK, a library that embeds Claude Code in TypeScript or Python applications. The engine is the one behind the Claude Code CLI, made callable from your application's code.